**Do my shell's Anthropic variables affect a Compose upgrade?**

*Question:* I keep `ANTHROPIC_API_KEY` exported in my terminal for everyday development. That can't touch a Docker Compose upgrade of self-hosted Claude Managed Agents, right? The server has its own config.

**Answer:** It can. Docker Compose passes the values of `ANTHROPIC_BASE_URL`, `ANTHROPIC_API_KEY`, and `ANTHROPIC_AUTH_TOKEN` from your terminal to the server, and the server then uses them for its model calls. Your development key or base URL could end up in use by the deployment.

Clear all three in the terminal where you'll run the Compose commands, before you run any of them:

```bash
unset ANTHROPIC_BASE_URL ANTHROPIC_API_KEY ANTHROPIC_AUTH_TOKEN
```